A vendor of HR onboarding software keeps two Anthropic organizations on Claude Platform on AWS. One serves its employees' internal tools, and the other handles requests from the businesses that buy its product. Anthropic has approved the vendor to offer Enterprise Frontier Safeguards (EFS, in beta) to its customers. A developer asks whether the record of Anthropic staff access works the same way in both organizations.

It doesn't. That record is Access Transparency, and when a company offers EFS to its customers, different Access Transparency rules apply, but only in the organization that carries the customers' traffic.

The internal organization keeps the standard behavior for Claude Platform on AWS: Access Transparency turns on for one workspace at a time, when EFS is turned on for it or a customer-managed key is attached.